**New to Claude Code here. I closed my terminal yesterday in the middle of a refactor. How do I get back to that chat?**

Use the `/resume` command inside Claude Code. Run it with nothing after it and a session picker opens, where you can choose the conversation you want. If you already know the session's ID or name, pass it as the argument and skip the picker:

```
/resume [session]
```

`/continue` is an alias, so either spelling does the same job. While browsing the picker you may notice some entries tagged `bg`. Those are background sessions, meaning sessions that were detached from a terminal to keep working on their own.